**I went looking for a `bearer_token:` option on the Ruby Bedrock client and don't see one. Where does my Amazon Bedrock token go?**

In Anthropic's Ruby SDK, the bearer token goes in `api_key:`, alongside `aws_region:`:

```ruby
require "anthropic"

client = Anthropic::BedrockClient.new(
  api_key: "your-bearer-token",
  aws_region: "us-west-2"
)

message = client.messages.create(
  model: "us.anthropic.claude-opus-4-6-v1",
  max_tokens: 1024,
  messages: [{role: "user", content: "Hello!"}]
)
puts message.content.first.text
```

The token authenticates with Bedrock instead of AWS credentials, and `message.content.first.text` gives you the reply text. This example calls Claude Opus 4.6. Models numbered 4.6 or lower don't support API version `2026-10-21` on Bedrock and can return a 400 error when it's sent. The latest SDK sends it by default, so pin the last major version before it.